**I assumed the setup interview in Claude for Legal was optional polish that I could skip and still get tailored results. Is that fair?**

No. The Claude for Legal README says to run the cold-start interview first, and it names skipped setup as the single most common reason a skill produces generic output.

The reason is what the interview writes. Running `/<plugin>:cold-start-interview` creates a practice profile, a plain-English file that describes your team's playbook, escalation rules and house style. It is saved at `~/.claude/plugins/config/claude-for-legal/<plugin>/CLAUDE.md`, and every other skill in that plugin reads from it.